**Q: What does the finished write-up from `/synthesize-research` contain? I'd like to know what I'd be handing my team.**

The synthesize-research skill in Anthropic's product-management plugin has Claude produce a structured research synthesis with these parts, in order:

1. **Research Overview:** the methodology, the research questions and the timeframe.
2. **Key Findings.**
3. **User Segments / Personas**, included if the research reveals distinct user segments.
4. **Opportunity Areas.**
5. **Recommendations.**
6. **Open Questions:** what the research did not answer.

The segments part is the conditional one. In the overview, methodology means the types of research and how many participants or sources were involved, and timeframe means when the research was conducted.